"New hires wait a week before anyone adds them to a group," says the office manager of an accounting-software startup. Its onboarding Q&A agent runs on a self-hosted Claude Managed Agents server, and the developer wants those ungrouped employees let in with basic access.

`default_role` fits. It belongs to an `auth.issuers` entry (an OpenID Connect issuer whose tokens the server accepts) and gives the role of a caller whose groups match no `roles` entry. Every issuer entry sets `roles`, `default_role`, or both.

```yaml
auth:
  issuers:
    - name: employees
      issuer_url: https://login.example.com
      audiences: [onboarding-agent]
      roles:
        - group: platform-team
          role: admin
      default_role: user
```

Set `default_role` only if everyone who can get a token for that audience should have access. If the same login system issues `onboarding-agent` tokens to outside contractors who shouldn't get in, omit `default_role` and grant access through `roles` alone.